Teams in Dana's monorepo have started adding their own review rules in their directories, and her repository-wide requirement for Dockerfiles stopped counting there. In Claude Approvals, the nearest policy file (`.claude/approvals.yml`) decides, and the `nested` key controls how a parent's rules relate to the policy files below it.

`nested` takes `overwrite`, `inherit`, or `bypass`. The file-level default is `overwrite`, and each rule defaults to the file's value. `inherit` keeps the rule in force under the policy files below, which is what Dana needs:

```yaml
# root policy file, under rules
  - purpose: "A Dockerfile change takes two people."
    paths: ["**/Dockerfile"]
    nested: inherit
    verdict: { claude: comments, seats: 2 }
```

`bypass`, on a rule with a `verdict`, applies that rule in place of the lower files' rules and of this file's `overwrite` rules. While the root file observes, none of its rules count under a directory's enforcing file, `inherit` rules included.